The Compliance API begins recording an organization's activity at the point it is enabled. Claude Enterprise organizations see a second effect from the same step: transcript capture starts for local sessions. A local session is a session that runs on a user's machine, and capture of its transcript on enablement applies to Claude Enterprise organizations.